Idris has just joined a private equity fund, and all he has been given is a general idea: specialist maintenance businesses might be good investments. He has no company names yet and wonders whether a research tool is useful this early.

Grasp, a connector in the Claude marketplace for private-market research, addresses this starting point in its listing. An investment thesis is a general argument about where to invest, and the listing says users can "Move from a broad investment thesis to final insights". The steps it describes include building target lists, refining them with structured research, and analysing financials and ownership. Grasp also claims that the connector surfaces "the opportunities no one else can". That statement is Grasp's own promotional claim, and Idris attributes it to Grasp when he describes the tool to his team.